WooCommerce Customer Support by Chatway, according to its Claude marketplace listing, lets users manage several customer channels in one shared inbox. The listing names five of them: website live chat, WhatsApp Business, Instagram DMs, Facebook Messenger and email. The plugin's wider purpose is managing WooCommerce customer support and sales inquiries with AI, working from Chatway conversations.